**Turning a deployment's cap off and back on**

Dropping the spend cap for a while and restoring it afterward is possible on a deployment in Claude Managed Agents (beta), though not on an individual session, where removal is one-way. To clear it, use `budget=None` in Python, `budget: null` in TypeScript or `budget: nil` in Ruby. Java callers write `.budget(Optional.empty())`, C# callers write `Budget = null`, and the CLI takes `--budget null`. Each is the language's way of expressing this JSON field:

```json
{"budget": null}
```